**How do I stop the risk detection emails?**

*Self-hosted Claude Managed Agents. One colleague wants out of these emails, and we may drop them entirely. Can I just empty the recipients list?*

Don't empty it: the server doesn't start when `mail.recipients` is an empty list.

For your colleague, an administrator removes that address from `mail.recipients` in the server's settings file and applies the change. To end all email, remove the whole `mail` section instead.

Consider what you would be giving up. Risk detection, which flags risky agent sessions, emails on two occasions: when a daily check finds new high-risk sessions, and when it pauses an agent. Removing the `mail` section silences both kinds of message.